**Pull requests from a Claude Tag DM**

The Claude GitHub App is the author of a pull request that Claude Tag opens from a one-to-one Slack direct message (DM), just as it is for pull requests opened from channels. What differs is repository access. For a user who has connected a Claude account, the DM session runs on that user's claude.ai account, so it can only work with repositories connected on that account.